A telehealth developer wants Claude to pull in web pages while working on requests that contain protected health information (PHI). His company has a zero data retention (ZDR) arrangement and a Business Associate Agreement (BAA) with Anthropic. A trial with the Claude API's web fetch tool succeeds, and the tool is listed as ZDR eligible, so he considers it cleared.

Being eligible for ZDR and being covered by a BAA are separate questions. The web fetch tool is marked "Yes" for ZDR and "No" for HIPAA, and the HIPAA Implementation Guide marks it as not covered. A ZDR arrangement doesn't block a feature like this, so the successful trial proves nothing about coverage.

He keeps PHI out of web fetch. For each feature that will handle PHI, he checks the guide at `trust.anthropic.com/resources` as well as the feature eligibility tables.